Short-lived credentials worry the developer of a calendar assistant. It reaches each user's schedule through an MCP server, the access token gets refreshed while a chat is still going, and the code restarts the whole conversation at every refresh to be safe.

Those restarts are unnecessary with a Messages API message thread, the beta feature (header `message-threads-2026-08-12`) that holds a conversation on the server between requests. `mcp_servers` is a fixed field, but each server's authorization token is exempt. A continue request can carry the refreshed token without triggering the 400 `thread_fingerprint_mismatch`.

Everything else in `mcp_servers` must match on every request of the thread. Pointing at another server, for example, calls for a new create request with the full conversation. Because the API stores neither MCP URLs nor tokens, `mcp_servers` goes on each request that uses it.